1M+ structured articles and national press coverage are the two outcomes credited to an Indonesian legal platform that began as an idea and was built with Claude Code at the Claude Code Hackathon. Both claims come from the description of a talk at Code w/ Claude 2026 Tokyo, which Pasal.id's Ilham Firdausi Putra delivered on the Builder stage.